Some time ago, a hospital's talent partner saved a list of candidates for a nursing director post. The search paused and has now restarted. He suspects that a few of those people have taken new jobs or stepped up where they are, and he does not want to contact them on the basis of old information.

The Lusha Talent Sourcing plugin for Claude includes a skill for this, named `keep-a-list-live`. Its marketplace description begins: "Report what changed on a saved candidate list, and work the list." The skill is meant for when the user asks what has changed, asks to refresh or update a list, or asks whether anyone has moved or been promoted.

His requests fit those cases directly. He might ask, "What has changed on my nursing director list?" or "Has anyone on this list moved or been promoted?" The skill's subject is a list already saved.